Three log lines stare back at a developer for a real estate agency who has just had an agent ask Claude for new listings. One shows `401`, and he wonders whether to roll everything back.

These are `request completed` lines from the `mcp-proxy` log of a Claude Enterprise MCP tunnel. Two fields matter. First, find the line whose `request_host` holds the connector's hostname. Then read `status`, which carries the MCP server's response:

| What the log shows | Meaning |
| --- | --- |
| `200` or `202` at the time of the request | The tunnel works. |
| `401` before sign-in | This is normal. |
| No line, or another status for the call | Find where the request failed. |

His `401` came before the agent signed in to the connector, and a `200` matches the time of the listings call, so the tunnel works.